**Dangerous `rm` and `rmdir` in bypass permissions mode**

The prompt for dangerous `rm` and `rmdir` commands changed in Claude Code 2.1.309 (October 22, 2026) for sessions in bypass permissions mode in the Desktop app and VS Code. Instead of prompting, Claude Code began denying the command at once and attaching a hint to rewrite it. The stated purpose was to let unattended sessions keep going. The change was specific to that mode and those two apps.